**Q: We don't use Slack. My understanding is that legal-builder-hub still works fine without it. Right?**

Right. Slack is optional for the `legal-builder-hub` plugin in anthropics/claude-for-legal. The plugin can use it to send notifications about new skills and updates, but the core features (browse, install, QA and update) work with file access alone. What changes is the timing of notifications. With Slack connected, they arrive in real time. Without it, update notifications surface the next time you run `/legal-builder-hub:registry-browser` or `/legal-builder-hub:auto-updater`, rather than reaching you proactively. The plugin's `cold-start-interview` skill checks the connector during setup and says that features lacking a connector fall back to manual instead of failing silently.